**Claude's message told me to look for "Allow Claude to work in channels with guests" under Advanced. I can't find it, and I'm a Slack admin. What am I missing?**

Two things. First, the label differs: the setting that Claude Tag's guest refusal message calls "Allow Claude to work in channels with guests" appears in the admin console as **How should Claude work in channels with guests**. The words "Claude Tag settings" in the message link to the admin page where it lives, and the setting is on a page's **Advanced** tab.

Second, the role the message names is a claude.ai organization owner, not a Slack admin. Those are separate roles, so ask an owner of your Claude organization about the change.